**Lab exercise: building an async Claude API client in three stages (Python)**

*Goal.* Start from the plain asynchronous client in Anthropic's Python SDK, change its HTTP backend for heavy concurrency, and set its retry count. A backend here means the library that sends the HTTP requests.

*Stage 1: the async client.* The synchronous class `anthropic.Anthropic()` has an async counterpart:

```python
import anthropic

async_client = anthropic.AsyncAnthropic()
```

In `anthropic` 1.0 and later, this client runs on the default `httpx2` backend, because the package is built on `httpx2` and no longer on `httpx`. The same change explains why `anthropic.Timeout` and `httpx2.Timeout` are one class.

*Stage 2: the aiohttp backend.* Imagine a job that tags thousands of product descriptions with many requests in flight at once. For such high-concurrency async work, install the extra `anthropic[aiohttp]` and hand `DefaultAioHttpClient` to the client through `http_client`:

```python
from anthropic import AsyncAnthropic, DefaultAioHttpClient

async with AsyncAnthropic(http_client=DefaultAioHttpClient()) as client:
    ...
```

*Stage 3: retries.* The number of automatic retries comes from `max_retries`. It can be given when the client is created or for one call through `with_options()`. A value of `0` switches retries off.

*Check your understanding.*

- Which backend does stage 1 use on version 1.0 or later? It uses `httpx2`.
- What must be installed before stage 2? The `anthropic[aiohttp]` extra is needed.
- Which argument receives `DefaultAioHttpClient()`? It goes to `http_client`.
- How would you make a failed request surface without another attempt by the SDK? Set `max_retries=0`.